Turning an existing Zoom meeting into a template, or listing meeting templates, for a sub account's users falls under the same permission as livestream handling. On the livestream side, an app can get the details, update the livestream and update its status. According to the Zoom plugin in anthropics/knowledge-work-plugins, the classic OAuth scope associated with these five APIs for sub accounts is `meeting:master`.